**Who repairs a badly encoded artifact file in Claude Code**

In most cases Claude handles the repair: it rewrites the file and retries the artifact publish. If you authored or exported the file yourself, re-save it in UTF-8 and restore each character that a previous paste, edit, or conversion dropped, wherever the replacement character now stands. This guidance covers Claude Code refusing a publish because the file isn't valid UTF-8 text or contains `U+FFFD`.